OpenArt's linked billing (beta), under which Anthropic bills a customer for Claude usage in OpenArt once a directly billed Claude Platform organization is linked, allows two ways to pay. The customer can use an existing Anthropic commitment or pay as you go. Two limits apply: some credits can't be used, and any subscription that OpenArt charges is billed separately.